Next Steps is the last block of the science teacher plan in Anthropic's `k12-lesson-differentiation` skill, and it routes exit-ticket results three ways:

```markdown
**Got it (exit ticket passes):** [connect to forward standard or upcoming lesson]
**Almost there:** [targeted small-group or conferring move — specific gap to address]
**Needs re-teaching:** [specific reteach strategy or Tier 2/3 flag if gap is persistent]
```

Students who pass move toward the forward standard or the upcoming lesson. The middle group gets a move aimed at a specific gap, and the Tier 2/3 flag for the third group applies when the gap is persistent.